`curl: (23)` has two different fixes in a Claude Code install, depending on the command that produced it. From a piped command of the form `curl ... | bash`, it calls for checking connectivity or using an alternative installer, and so does `curl: (56) Failure writing output to destination`. While saving `install.cmd` or an apt signing key, it appears as `curl: (23) client returned ERROR on write` or `curl: (23) Failure writing output to destination`, and the fix is to download to a folder you can write to.